Clutch reports the scale of its data in its Clutch.co listing in the Claude marketplace. By Clutch's own account, users get access to data on 430,000+ vetted companies located across 150+ countries, along with 300K+ verified client reviews. These companies are business-to-business service providers, such as agencies and consultants, that a user might hire for a project.